A veterinary clinic network wants an agent that works through pet owners' follow-up messages, many with photos of healing paws or rashes, and drafts notes for staff to review. The team has chosen Claude Managed Agents and now has to pick a platform where the agent can see those pictures.

Vision in Managed Agents is available for all models on four platforms:

- Claude API
- Claude Platform on AWS
- Claude Models on Google Cloud (Anthropic managed)
- Amazon Bedrock

Amazon Bedrock is the only one of the four that limits how images arrive: it accepts base64 sources only, meaning the image is encoded and embedded in the request body. If the clinic's photos sit at web addresses, a Bedrock deployment must download and encode each one first. The other three platforms carry no such base64-only note for Managed Agents.